While reviewing a new hire's Claude Code settings, an engineering manager spots a hook meant to skip one repetitive approval dialog. The new hire couldn't recall the tool's name and typed `.*` in the matcher to make it work.

This is a `PermissionRequest` hook, a shell command that Claude Code runs when it's about to ask for permission, and it returns `"behavior": "allow"`. The matcher determines which tools it answers for. With `.*`, or with the matcher left empty, the hook would auto-approve every tool permission prompt, file writes and shell commands included.

The manager asks for the matcher to be as narrow as possible. The new hire only wanted to skip the prompt shown when a plan is ready, so the right value is `"matcher": "ExitPlanMode"`, which leaves all other prompts unaffected.